**Opting in on each turn of a server-held conversation**

Sending a beta header once, at the start of a conversation, is not enough when the Claude Messages API is holding that conversation for you through the `thread` field. The opt-in has to be repeated on the second request, the third, and all that follow. For this beta feature, message threads, the value to put in `anthropic-beta` each time is `message-threads-2026-08-12`.